**Q: Segment 1 is done and I've extracted its audio. What does the QuickDesign command look like for the remaining segments so the voice matches?**

For segments 2 through N, the QuickDesign skill's voice-continuity workflow passes the extracted audio as the voice reference:

```bash
quickdesign video generate \
  --provider seedance \
  --reference-image <same-or-different-image> \
  --reference-audio ~/path/to/seg1-audio.mp3 \
  -p "<scene + 'The person says: \"...\"' + no-music + no-subs + 9:16>" \
  --duration 12 --resolution 1080p --aspect-ratio 9:16 \
  --wait -o segN.mp4
```

The reference image may be the one used before or a different one. Each prompt holds the scene, that segment's own quoted speech, no-music, no-subtitles and 9:16. Seedance 2.0 R2V (reference-to-video) generates native audio for the segment while matching the voice character of `seg1-audio.mp3`.